**Which fields can an error handler count on?**

A handler for failed project tags calls (Claude Admin API, beta) can read a top-level `type` set to `error`, then `error.type`, `error.message` and `request_id`. It can't assume a `details` object, because `404` errors and most other errors outside the coded ones have none. A specific reason, such as `unknown_tag_key`, shows up in `error.details.error_code` on many, but not all, `400` and `403` responses. This layout is the API's standard error shape.